`/journal-entry` is a skill in the Finance plugin for Claude Cowork. It prepares journal entries for month-end close with proper debits, credits and supporting documentation. The skill is one of eight close-week skills that ship with the plugin, and it works as a starting point: a user can edit it with feedback so that it follows the team's own practices.